**CSS Grid and flexbox compared for responsive cards**

Anthropic's article "Build responsive web layouts" (October 10, 2025) separates the two CSS layout methods by how many dimensions a design has to control.

| | CSS Grid | Flexbox |
|---|---|---|
| Suited to | Two-dimensional layouts | One-dimensional layouts |
| Strength | Precise control over both rows and columns | Natural wrapping based on available width |
| Card example | Cards that must align in both directions, or items that fill available space automatically with `auto-fit` and `minmax()` | Cards that should wrap naturally as width allows |

For most card grids the article favors Grid, with one declaration that it says provides the most flexible responsive behavior and needs no media queries:

```css
grid-template-columns: repeat(auto-fit, minmax(300px, 1fr))
```

The article adds that Claude can analyze a specific set of layout requirements and recommend which approach fits the design's constraints.

A developer who wants the reasoning behind such a choice can ask Claude.ai, the browser-based interface, directly. The article's sample question is "Why use flexbox with flex-wrap instead of CSS Grid for this navigation?" By its account, Claude.ai breaks down the trade-offs between layout methods, covering browser support, layout flexibility and the use cases where each approach makes sense. The stated benefit is an understanding of underlying principles rather than copied patterns.

That use matches how the article divides the work between Anthropic's tools. Claude.ai is recommended for quick prototyping, learning responsive patterns and producing boilerplate HTML and CSS with no setup. Claude Code is recommended for refactoring existing codebases, where it scans the stylesheets and implements targeted fixes directly in the files.